Phrases such as "meeting sdk macos", "zoom macos sdk", "mac custom ui", "mac default ui", "join meeting mac" and "start meeting mac" are listed as triggers for one skill in the Zoom plugin of the anthropics/knowledge-work-plugins repository. That skill is zoom-meeting-sdk-macos, which deals with Zoom meetings embedded in native macOS apps. Directly above the `triggers` field in its SKILL.md frontmatter, the skill is marked with this line:

```yaml
user-invocable: false
```